**I assumed fine-grained tool streaming would introduce its own event types. Where are they?**

There are none. On the Claude API, a tool with `eager_input_streaming: true` streams its input through the same `input_json_delta` events as standard tool-use streaming. The accumulation steps are identical too: start an empty string when the `tool_use` block opens, append each `partial_json` fragment, and parse once the block closes. Those steps hold with the field set or omitted.

What differs is how much you can trust the final string. In standard buffered streaming, the API buffers and validates each parameter value before sending it. With fine-grained streaming, the server forwards fragments without validating them, so the concatenated result might not parse as JSON. Guard the parse accordingly.